Someone who keeps a blurry, noisy or old photo in a MegaScenes library and wants it sharpened and restored can find a plugin for that job in the Claude marketplace. Its listing names four results: detail that is cleaner, grain that is reduced, faces that are restored, and a resolution that is higher. The photo to be fixed comes from the user's own MegaScenes library. The plugin is listed under the name Image Enhancer.